**Turn two of a chat: what has to be repeated?**

*Terse version: first message had the beta and `fallbacks`. Second message needs them too?*

Yes, both. Server-side fallback on the Claude Messages API is in beta and is set on each request, so every later call in the conversation sends the beta value and the `fallbacks` field again. In the Python SDK, with `history` holding the conversation so far (including the earlier assistant turn with its `fallback` block, if one appeared):

```python
response = client.beta.messages.create(
    model="claude-opus-5-6",
    max_tokens=1024,
    fallbacks="default",
    messages=history,
    betas=["server-side-fallback-2026-07-01"],
)
```

A simple approach is to build those two arguments in the function that sends every turn, so that no follow-up request goes out without them.